# How a Deprecated MCP Feature Leaves the Specification

The Model Context Protocol (MCP) gives individual specification features three states: Active, Deprecated and Removed. The rules for moving between them come from SEP-2596, the Specification Feature Lifecycle and Deprecation Policy, a Final Process SEP created on 2026-04-17. A SEP is the proposal through which an MCP specification change is reviewed. This passage describes the policy as accepted; the current specification and its changelog hold the authoritative requirements.

Deprecation needs a SEP, but the final step does not. Once the minimum deprecation window (the number of months a feature must stay Deprecated, normally at least twelve) has elapsed, the Core Maintainers may carry out the removal at their discretion. They do so during release preparation and under the governance decision process, with no separate removal SEP.

One check is mandatory first. If the deprecation SEP named a migration target, the Core Maintainers MUST confirm that the target is still Active before they remove the old feature.

The end of the window makes a feature eligible for removal and nothing more. No timer deletes it, and a feature can stay Deprecated far longer than its minimum window.

When the maintainers do decide to remove it, three things change:

1. The feature is deleted from `schema/draft/schema.ts`, where it has an entry, and from the draft specification prose.
2. That revision's `changelog.mdx` receives an entry under the "Removed" heading. The entry links to the deprecation SEP and to the last Final revision in which the feature was present.
3. The feature's row in the deprecated registry, the single page listing Deprecated features, moves to the Removed section and links to the new changelog entry.